**Signing in and out of Claude Code**

*Total beginner question. I'm inside a Claude Code session and want to sign out of my account, then sign in again later. Is there a command, or is it buried in a settings screen?*

There is a command for each direction. `/login` signs you in to your Anthropic account, and `/logout` signs you out from it.

```
/logout
/login
```

Type one at the start of your message, since Claude Code recognizes a command only there. If you forget the names, type `/` followed by a few letters, such as `/log`, to filter the list of commands available to you.